**Q: Is the summary step in Claude API compaction free? If not, where do I see it?**

You pay for it. Compaction is the server-side edit that summarizes a long conversation and continues from that summary, and the summarization call is billed like any other request. It appears under `usage.iterations`, so read that field when you add up what a compacted session cost. Including it matters when you judge whether compaction is worthwhile, because the feature pays only in sessions long enough to need it. In the runs measured for Anthropic's platform docs, it removed roughly a third of the bill on the long run and saved nothing on the short run.